**Q: If a conversation goes from a 5.2 model down to the older version, does the request blow up on the newer thinking blocks?**

It succeeds, but the newer model's reasoning doesn't come along.

For Fable: Claude Fable 5 can't read `thinking` blocks from Claude Fable 5.2. When a router or fallback switches a conversation to Claude Fable 5, the API drops those blocks and Claude Fable 5 runs without them. You aren't billed for the dropped input tokens, and with the `thinking-binding-controls-2026-08-01` beta header, `input_transformations` lists each one with `reason: "model_binding_mismatch"`.

For Mythos: Claude Mythos 5 can't read Claude Mythos 5.2's blocks either. The API drops them and the request still goes through.